Chats and projects still waiting to transfer after an unsuccessful move from a personal Claude account would be left behind for good if the user picked "Start fresh" as a workaround. For that reason, someone whose move to a Team or Enterprise organization fails should leave that option alone, attempt the migration once more, and reach out to Support if it fails a second time.